**Catalog visibility in a Claude Code `marketplace.json`**

`marketplace.json` is the catalog of a Claude Code plugin marketplace, and everyone who adds the marketplace sees all of it. Its plugin entries have no audience field, which means an entry can't be shown to some users and hidden from others. An owner who needs different groups to see different plugins hosts a separate marketplace for each audience and sends each group its own `/plugin marketplace add` command.